**`print_nutrition_info`**

`print_nutrition_info` is the custom Claude API tool defined in Python in the Claude Cookbook recipe "Using vision with tools". Its description reads "Extracts nutrition information from an image of a nutrition label". The tool's `input_schema` declares five properties, each of type `integer`: `calories`, `total_fat`, `cholesterol`, `total_carbs` and `protein`. None of them is left out of the `required` list, which names all five:

```python
"required": ["calories", "total_fat", "cholesterol", "total_carbs", "protein"]
```

The definition is stored in the variable `nutrition_tool` and sent to `claude-opus-5-5` together with an image of a label.